**`/logout` and `claude auth logout` with MCP servers**

`/logout` and `claude auth logout` changed in Claude Code 2.1.347 to ask MCP servers to revoke recently used logins where possible. Some servers also sign you out on your other computers when this happens. The release added a warning to both commands that names the MCP server logins that could not be revoked.

```
/logout
claude auth logout
```